**Batch loops as a filter in front of the model**

A batch loop in programmatic tool calling is code that Claude writes to call your tool repeatedly inside a code execution container, using tool version `code_execution_20260120` or later on the Claude API. Large result sets are handled by that code before anything returns to Claude. Only the aggregated conclusion, such as the name of the best region and its total, goes back to the model. The raw rows stay out of the context window, and the tokens they would have used are saved.